Leaders at Cox Communications wanted "actual marketing automation," which they set apart from automating individual steps in a flow or adding SaaS applications that merely ease the work people already do. They kept asking for it over five years, and the person fielding that request was Eric Pace, head of Cox's AI Center of Excellence. According to the June 29, 2026 Claude case study about Cox, the pieces needed to build that kind of automation had only recently come into existence.